A refused write from the worker's file tools, or a shell-created file that never shows up in any memory store, can both come from choosing the wrong location in a self-hosted Claude Managed Agents sandbox (beta). With a store at `/mnt/memory/user-preferences/`, a path like `/mnt/memory/draft.txt` lies outside it. File tools reject such a path, and no sync ever picks up what a shell command leaves there. The rule covers everything under `/mnt/memory/` that isn't inside a store directory: it must not be treated as scratch space.